A developer of a chemistry homework helper turned on automatic resending of declined requests to a second model. His Python code calls `client.messages.create`, and he wants to confirm that this is the right path before relying on the feature.

He should change the path. The Anthropic SDK's refusal-fallback middleware resends a request to a fallback model when Claude declines it with `stop_reason: "refusal"`, and it acts on requests sent through the beta messages interface. The spelling varies by language:

- Python: `client.beta.messages`
- C# and Go: `client.Beta.Messages`
- Java: `client.beta().messages()`
- PHP: `$client->beta->messages`

For the homework helper, the fix is to route the calls through `client.beta.messages` and keep the refusal-fallback middleware registered, because it runs only when registered. If the team's Java service needs the same behavior, its calls go through `client.beta().messages()`.